Compliance Access Keys, the `sk-ant-api01-` keys created in claude.ai for the Claude Compliance API, do not expire on their own. To stop one from working, delete it. Deletion takes effect on the next request, and there is no grace period during which the old secret is still accepted. A Console Admin API key (`sk-ant-admin01-`), created in the Claude Console, behaves the same way when deleted: the removal applies from the next request onward.